A tutoring app team adopts early-access Claude features quickly and now plans to bring its own encryption key. The lead developer assumes that every feature will be covered and will keep working as it does today.

Neither assumption is safe with customer-managed encryption keys (CMEK) on Claude Platform. Beta and research preview features that Anthropic doesn't list in CMEK coverage for Claude Platform might not be covered. Some are listed, such as Claude Managed Agents (beta) and the MCP connector (beta), so the developer should compare each early feature the app uses against the coverage list. CMEK also turns off or changes some features, for example History and Share in the Claude Console's Playground. Anthropic's list of those changes is not exhaustive, and the team should review it together before setting up CMEK.